Educators who begin with Claude Academy's "AI Fluency for educators" will get only light coverage of the foundational AI Fluency concepts. Anyone wanting a deeper grasp of those foundations should finish a different course first and then move on to the educator-focused curriculum. The course to take beforehand is "AI Fluency: Framework & Foundations".